**Q: I assumed the Papermark plugin only handles uploading and sharing, and I'd have to go elsewhere to see what investors looked at. Correct?**

That's mistaken. The Papermark plugin in the Claude marketplace also covers analytics, and you can review them from Claude. Papermark's listing says you can "review page-level analytics to see exactly what buyers and investors are reading." Page-level means the figures are reported for individual pages of a shared document. You ask for them in natural language, the same way you would ask Claude to upload a document to your Papermark data room or generate a share link.